# Comparing the Two Tool Prefixes of the Elastic Cloud Serverless Plugin

The Elastic Cloud Serverless plugin for Claude links Claude to an Elastic Cloud Serverless project. Its Claude marketplace listing shows 21 tool names, divided between two prefixes (the shared opening part of each name). The `platform_core_` prefix covers 14 tools, twice the 7 covered by `platform_workflows_`.

**`platform_core_`: 14 tools on mixed subjects**

Two names refer to ES|QL queries:
- `platform_core_execute_esql`
- `platform_core_generate_esql`

Five refer to search, documents or indices:
- `platform_core_get_document_by_id`
- `platform_core_get_index_mapping`
- `platform_core_index_explorer`
- `platform_core_list_indices`
- `platform_core_search`

Five refer to workflows:
- `platform_core_execute_workflow`
- `platform_core_generate_workflow`
- `platform_core_get_workflow_execution_status`
- `platform_core_list_workflow_executions`
- `platform_core_resume_workflow_execution`

Two fall outside those clusters:
- `platform_core_list_inference_endpoints`
- `platform_core_product_documentation`

**`platform_workflows_`: 7 tools under a single subject**

- `platform_workflows_get_connectors`
- `platform_workflows_get_examples`
- `platform_workflows_get_step_definitions`
- `platform_workflows_get_trigger_definitions`
- `platform_workflows_get_workflow`
- `platform_workflows_validate_workflow`
- `platform_workflows_workflow_execute_step`

**How the groups differ**

The core group spans queries, search, indices, workflows, inference endpoints and product documentation, while the second group carries the workflow label on every name. Workflows are the one subject that appears under both prefixes. The names for generating a workflow and for executing one sit under `platform_core_`, whereas the names for getting a workflow and for validating one sit under `platform_workflows_`. The verb `generate` appears twice, both times in the core group: once paired with `esql` and once with `workflow`.